**The Claude Tag API says we "may use" customer-managed encryption keys. May? Either we do or we don't, right?**

The code behind that wording, `cmek_not_ruled_out` (status `400`), covers three situations. Your organization uses customer-managed encryption keys (CMEK), it's approved for them, or its setup is one in which Anthropic can't rule them out. Approval alone is therefore enough to get this error.

In all three cases the API refuses what it refuses under `cmek_operation_unsupported`: adding a repository or plugin to a Bundle, and adding or updating a credential or domain entry. To learn what your organization can change, ask your Anthropic account team. This applies to the Claude Tag API beta, which only Claude Enterprise organizations can use.